**`sessions.update()`, archive and delete compared under an open run**

`sessions.update()` on a session's `agent` has one outcome while a dynamic workflow run is open in Claude Managed Agents (beta): a 400 with `workflow_run_open`, for paused runs too. Archive and delete are less predictable. The server might refuse them with a 400, whose `error.details.error_code` can be `"workflow_run_open"`, no matter which status the session reports. It might also accept the request and end the run. For that reason, send neither while you still want what the run is producing.